Mei Ling runs internal tooling for a publishing house. Her request for a new area for the editorial team included a choice about Anthropic's staff review, and it failed. She wonders whether something half-finished was left behind that she must clean up.

The response from Create Workspace, a beta endpoint of the Claude API (`POST /v1/organizations/workspaces`), had HTTP status 400 and `human_review_not_available` in `error.details.error_code`. That code means human review can't be set on the Workspace in the way she requested. It also answers her worry: the request changed nothing.

The setting is `inference_data_privacy.human_review`, and `inference_data_privacy` requires `efs-2026-10-01` in the `anthropic-beta` header. To move forward, Mei Ling should read the error's `message`, which says what to do instead. Her tool should display that text along with the code.